The Anthropic SDK for Java, developed in the GitHub repository anthropics/anthropic-sdk-java, gives Java applications access to the Claude API. Its documentation is hosted at platform.claude.com/docs/en/api/sdks/java. For anyone who wants that documentation changed, the repository's CONTRIBUTING.md gives one instruction, which is to open an issue with the suggestion.